While reconciling logs for a customer-survey classifier, a finance analyst finds a Claude Messages API call whose reply was an empty string yet shows output tokens used. She flags it as a billing error and asks the developers to recount from the visible text.

The record is consistent with how the API works. Anthropic's API bills and rate-limits by token counts, which appear in the response's `usage` object. Before the model sees a request, the API transforms it into a format suitable for the model, and the model's output passes through a parsing stage before it becomes the response. The counts in `usage` therefore do not match one-to-one with the visible content of the request or response. `output_tokens` is non-zero even when Claude's response is an empty string.

She closes the ticket and bases the reconciliation on the `usage` values.